**Design note: planning a Claude integration in the Claude 3 era**

This note collects planning points from the evaluation set in the Claude Cookbook's Retrieval Augmented Generation guide, published July 2, 2024. They date from the Claude 3 models and should be read as a record of that period.

**Capabilities.** Four enterprise capabilities were listed for Claude at the time: a 200K token context window, tool use for integrating with specialized applications, multimodal input, and enterprise-grade security and data handling for sensitive information.

**Model choice.** High-throughput tasks, with sales forecasting and targeted marketing as the examples, called for a balance of intelligence and speed. Among the Claude 3 models, Claude 3 Sonnet was identified as giving the best balance for this work. Claude 3 Haiku was not the recommended model for it.

**Connecting to an external system.** Two main approaches were described.

- A push-based design uses webhooks. It scales better, and its cost is a public endpoint, whose exposure has security implications.
- A pull-based design takes less effort to implement. It is less efficient, because it makes unnecessary system calls.

A team that needs scale and can accept an exposed endpoint has reason to choose push. A team that values a simple build and can tolerate wasted calls has reason to choose pull.

**Prompt content.** Three benefits were given for putting examples in a prompt to the Claude models of that period. Examples lower the chance that instructions are misinterpreted, they enforce a consistent structure and style, and they steer Claude toward the desired output. An integration that needs its responses in a uniform format benefits most directly from the second point.